What is the shortest settings file that will work? A beekeeping co-op's one developer wants to type as little as possible to host a hive-records agent on Amazon EKS with `cma-sandboxes`, the Helm chart that runs a sandbox per Claude Managed Agents (beta) session.

Three settings are mandatory, and the install fails if they're missing. Saved as `cma-values.yaml`:

```yaml
platform: eks
egress:
  clusterCIDRs:
    - 203.0.113.10/32     # your cluster's Kubernetes API endpoint
  cmaServer:
    public: true
```

`platform` accepts `gke`, `eks`, or `generic` for any other cluster. `egress.clusterCIDRs` lists addresses that sandboxes must not reach, so the example address should be replaced with the real endpoint. `egress.cmaServer.public` is `true` because the Claude API has a public address.

In cases that the chart's install guide describes, `egress.clusterIsPrivate: true` takes the place of `egress.clusterCIDRs`.